**Q: I heard newer Claude Desktop on 3P builds retry on their own, so we can keep replacing the provider's thinking-block errors with our gateway's own wording. Correct?**

Only partly. On models with preserved thinking, the provider can reject a request because of the earlier thinking blocks in it. In Claude Desktop 18.19841.1 or later, if your LLM gateway replaces that rejection with a `400` or `422` that contains only the gateway's own text, the session can send the request two more times. If one of those requests succeeds, the user sees only the reply.

You can't depend on that recovery, because the session doesn't send the two extra requests in every case. Keep forwarding the provider's status code and error body unchanged.